**Q: We have several federation rules on one issuer. I figured Anthropic tries them in order and uses the first that matches my JWT. How do I control the order?**

There is no order to control, because Anthropic performs no implicit rule search. In Workload Identity Federation for the Claude API, federation rules (`fdrl_...`, each binding an issuer to a service account) are evaluated by ID. Your client names the rule to use in the exchange request, where it trades the provider's JWT for an Anthropic access token. Anthropic then verifies that the JWT satisfies the match criteria of that specific rule. Configure each workload with the ID of the rule it should use.